# Review comments on a Bash helper that looks up a connector from a feed activity

This helper takes the `mcp_server_id` from an `admin_connector_request_resolved` activity, which the Activity Feed records when a connector request is decided. It calls the Connectors API (Admin API; beta for Claude Enterprise, unavailable with HIPAA readiness enabled) using a Compliance Access Key with `read:compliance_org_data` while the Compliance API is on.

```bash
lookup() {
  mcp_server_id="$1"
  curl --fail-with-body -sS \
    "https://api.anthropic.com/v1/organizations/connectors/$mcp_server_id" \
    -H "x-api-key: $ANTHROPIC_COMPLIANCE_ACCESS_KEY" \
    -H "anthropic-version: 2026-10-21" \
    -H "anthropic-beta: ce-connectors-2026-09-16"
}
```

**Wrong kind of ID.** `/connectors/{connector_id}` expects a connector's `id`. The activity's `mcp_server_id` points to the directory connector that was requested, so it doesn't belong in this path. Request and block paths use `{directory_connector_id}`, which is the `directory_connector.id` of a request or block.

**Plan for mismatches.** When the decision was made in claude.ai, `mcp_server_id` can be an older identifier. The caller should tolerate a value that matches no current entry.

**Get connector IDs from the list.** `GET /v1/organizations/connectors` returns the organization's connectors, Anthropic-added ones included, each with its on or off state, restricted tools and who added it. Use an `id` from there for the single-connector call or for `/connectors/{connector_id}/rbac_roles`, which reports what each custom role allows on that connector.

**Don't infer blocks from the decision.** The caller prints "denied" for every `dismissed`, yet setting a block records `dismissed` too, and removing a block on its own records `approved` with `resolved_count` of `0`. The activity never states that a block changed. `GET /v1/organizations/connector_request_blocks`, or its `/{directory_connector_id}` form, returns what the organization has blocked from requests.

**Output handling.** Entries that name a member include the user ID, name and email address, so all three reach the helper's output.